**MCP connector on Amazon Bedrock: gateways and ARNs**

The MCP connector in Claude Managed Agents on Amazon Bedrock (beta) connects agents to Amazon Bedrock AgentCore Gateways, which serve as the MCP servers on that platform. You identify a gateway by its Amazon Resource Name (ARN), not by a URL. Two responsibilities belong to the gateway itself: it holds the credentials for its tools, and it sets the names of those tools.